**Malformed fix records are stopped before rendering**

An id that `--prepare` never laid out in `findings/`, a required `F<n>.diff` that is absent or lacks a `diff --git` section, a declined unit without a reason: each stops the Claude Security plugin for Claude Code from rendering patch products. So does a malformed id, an unrecognised status, or an attack path with no text or an unknown kind. The `attempts` count also fails when it is not a whole number, is absent from a written or declined unit, or is 0 on a written one. The script enforcing these rules on `patches.json` is `patch_artifacts.py`.